An accessibility-audit bot needs to file its findings on GitHub. Its developer has the endpoint address and a personal token on hand, and sketches a settings object with the address, the token and nothing else.

That sketch has one field too many and two too few for the MCP connector, the beta Claude Managed Agents feature that connects an agent to Model Context Protocol (MCP) servers. Each entry in the agent's `mcp_servers` array defines one connection and needs three fields:

```json
{"type": "url", "name": "github", "url": "https://api.githubcopilot.com/mcp/"}
```

`type` must be `"url"`, `name` identifies the server within the agent, and `url` is the remote endpoint. The token stays out, because authentication is supplied through a vault at session creation. A matching `mcp_toolset` in `tools` is also needed. On Amazon Bedrock, AgentCore Gateways replace server URLs.